The `name` field is a required part of the YAML frontmatter in a hookify rule, the markdown file format used by Anthropic's hookify plugin. It serves as the rule's unique identifier. The writing-hookify-rules skill asks for kebab-case (lowercase words joined by hyphens) and for wording that is descriptive and action-oriented. A name should start with a verb such as warn, prevent, block, require or check.

```yaml
name: warn-dangerous-rm
```